Better reasoning results, according to Anthropic's evaluations, reliably come from letting Claude choose its own thinking amount instead of fixing a token count in advance. Fixing the count is extended thinking, written `thinking: {type: "enabled", budget_tokens: N}` in a Claude API request. It remains the only choice on Claude 4.5 and earlier, so getting the better-performing mode from those models requires a model migration. Claude 4.6 and later models and Claude Mythos Preview support that mode, which is adaptive thinking, requested without any budget as `thinking: {type: "adaptive"}`.